Showing tokens live while still retrying refusals takes ordinary Python streaming code plus a state object. Text comes from `stream.text_stream`, and `stream.get_final_message()` supplies the full response, whose stop reason needs a check because streams don't retry every refusal.

```python
from anthropic import Anthropic, BetaFallbackState, BetaRefusalFallbackMiddleware

client = Anthropic(
    middleware=[BetaRefusalFallbackMiddleware([{"model": "claude-opus-4-8"}])],
)
state = BetaFallbackState()

with (
    state,
    client.beta.messages.stream(
        model="claude-opus-5-5",
        max_tokens=1024,
        messages=[{"role": "user", "content": "Explain stack canaries."}],
    ) as stream,
):
    for text in stream.text_stream:
        print(text, end="", flush=True)
    response = stream.get_final_message()
```

This pattern is streaming with Claude's client-side fallback (beta), with `BetaFallbackState` remembering the model that took over.